Nonprofit staff who want to learn how to adopt AI responsibly, see practical examples of its use, and get guidance on organizational implementation have a dedicated course available, with a completion badge they can share. This training resource, which accompanies Claude for nonprofits, is called AI fluency for nonprofits.